**Q: If a subagent runs out of output tokens halfway through an answer, how would the caller ever know? I'm looking at the Claude orchestration mode example in Python.**

The loop labels it. Subagent requests in this Claude API example set `max_tokens=64000`, and when a response comes back with `stop_reason` equal to `max_tokens`, `run_subagent` keeps the partial text and adds a warning at the end:

```python
if response.stop_reason == "max_tokens":
    text += "\n\n(warning: subagent response was truncated at max_tokens)"
return text
```

Here `text` is the response's text blocks joined together. The loop doesn't raise an error or send another request; it returns right there. Whoever receives the string gets what was produced and can see that it was cut short.